Roughly 200pt for K-2, 150pt for grades 3-5, 130pt for grades 6-8 and 115pt for grades 9-12 are the default heights of the room students get to write after a task in the `k12-lesson-plan-creation` skill from anthropics/k12-teacher-skills. These sizes apply when an `answer_box` block in the skill's `lesson.json` file omits `height_pt`. Where students respond inside a `fill_table` organizer or by working on a `number_line`, that block is itself the writing surface.

```json
{"type": "answer_box"}
```